The `email` and `profile` scopes control two details that an OAuth app can receive through signing in with Claude, the beta sign-in option for MCP connectors. Requesting `email` puts the person's email address in the ID token from `auth.claude.com`, and the developer reads it together with the `email_verified` claim to match an existing account. Requesting `profile` adds the person's name, but only if their Claude account has a name, so the name can be absent even when the scope was requested.